**Decision guide: can your staff's organization get Enterprise Frontier Safeguards?**

Enterprise Frontier Safeguards (EFS) is in beta, offered under your agreement with Anthropic; examples are the Internal use only terms, the Commercial Terms of Service, and the Service Specific Terms. The questions below determine which path applies to your employees' use of Claude.

**Do you serve Claude to your own customers?**
If not, use the standard EFS setup on Claude Platform. The internal-organization route, in which a separate organization for staff is linked to the one carrying customer traffic, is for companies that do serve customers.

**Does the organization process protected health information (PHI)?**
On Claude Platform, accepting the EFS terms grants access only to organizations that don't process PHI. Holding a Business Associate Agreement (BAA) with Anthropic leaves that rule in place.

**Do you have a BAA and want EFS on a cloud platform?**
With a BAA, EFS is not currently available on Claude Models on Google Cloud (Google managed) or on Amazon Bedrock.

**Do you have both a BAA and Legacy Zero Data Retention (ZDR)?**
Use EFS in a new organization. Don't confirm that your current organization is free of PHI, whether in the Verification Portal or by telling your account team.

**Is HIPAA readiness on for the internal organization?**
Then that organization can't get EFS, and the setting can't be turned off. If it's off today, keep it off.